**`safe mode · customizations are off`**

`safe mode · customizations are off` is a line in the peek panel (`Space` on a row) of Claude Code's agent view, which is in research preview. It means the background session runs with your customizations turned off because you started it from your shell with `claude --bg --safe-mode`. Leaving the session that way is fine. To continue the conversation with customizations back on, run these two commands in your shell, in order:

```bash
claude stop <id>
claude --resume
```